**How to install the newest version of Claude for iOS by hand**

Claude for iOS, Anthropic's mobile app for Apple's iOS, does not always show the latest features right away. When a feature you expect is missing, the installed app may be behind, and a manual update through the App Store is the thing to try. The procedure is Apple's own App Store routine, so it takes place in the App Store app and not inside Claude.

1. Launch the App Store.
2. At the top of the screen, tap the "My Account" button. Your photo may appear there instead, in which case tap the photo.
3. Scroll down until you reach the pending updates.
4. Find Claude for iOS in that list and tap "Update" beside it.

The fourth step is the one that does the work: tapping "Update" next to Claude for iOS brings the app to its newest version. The first three steps only get you to the list where that button lives.

One group of users should know about an exception before starting. Claude for Intune is the managed edition of Claude for iOS offered for Enterprise plans. If your organization installed it through Intune, the timing of updates is in the hands of your IT team, so they decide when a new version reaches your device.